"Research preview" describes one side of this feature and "available" describes the other. Reaching a private Model Context Protocol (MCP) server from a Messages API app or a Managed Agents agent is a research preview on Claude Platform. Reaching it from claude.ai as a member of a Claude Enterprise organization is available, with access arranged by your Anthropic account team. The feature in both cases is MCP tunnels.